Turning off organization-level memory in a Claude Team or Enterprise organization is an owner's action that makes Claude stop using and saving memory for all users. Users can't turn it back on for themselves afterwards. The switch doesn't apply to Claude products that have their own memory, like Claude Tag and Claude Science, and some projects also keep using their own project memory.